Two developers disagree about where the logic that steers their agents should live. One wants a full framework with many layers; the other wants something she can read and edit quickly.

Caylent's choice for Caylent Accelerate, its agentic delivery system, is a worked case. When the cloud consultancy rebuilt Accelerate, it passed over heavier orchestration frameworks because they added abstraction its pipelines didn't need. It chose the Claude Agent SDK, a collection of tools for building agents on top of Claude Code.

The SDK let the team define agent behavior directly in markdown. Orchestration logic, the instructions that govern how the agents' work proceeds, stayed in prompts rather than in application code. In Anthropic's case study, the Caylent team said this made Accelerate "faster to build, easier to iterate, and simpler to debug."